A freelancer named Odile has built a genealogy research agent that stores family-tree findings in a spreadsheet she pastes back in by hand. She wants something built in, and she wants to know where she could offer it to clients.

Claude Managed Agents memory stores replace the spreadsheet by letting the agent carry information across sessions. They are in beta on four platforms:

1. Claude API
2. Amazon Bedrock
3. Claude Platform on AWS
4. Claude Models on Google Cloud (Anthropic managed)

The conditions vary. Sessions on self-hosted environments can't use memory stores on the third and fourth platforms. Amazon Bedrock gives the agent service-run memory tools, not a directory mounted in the sandbox, and its memory store requests use the `managed-agents-2026-04-01` beta header. The other three take `agent-memory-2026-07-22`.